Rising Academies, the developer of the Claude-based tools Rori and Tari, recognized from its school work that many learners in most educationally disadvantaged regions move through the curriculum without mastering critical skills. The resulting knowledge gaps compound over time. Product Manager Owen Henkel said that students in large classes often receive minimal individual attention and meet increasingly complex material before mastering fundamentals, "like attempting college chemistry without the necessary background knowledge."